**The anchor text's Materials line in `k12-lesson-plan-creation`**

The Materials line for the anchor text, the main text of an English language arts lesson, says where that text comes from so the teacher can put it in front of students. Under the Claude for Teachers skill `k12-lesson-plan-creation`, public-domain text ships with the package. Copyrighted text is cited by title, author, date and source, and the teacher provides copies, which Claude is told to say in chat as well. A URL is included only after confirming that it resolves; otherwise the citation stands on its own.